**Code review: cost comments on a Claude API support assistant**

The pull request adds a request builder for a support assistant on the Claude API. The reviewer read it for cost and left five comments.

**System prompt.** The builder writes the current timestamp and a request ID into the system prompt. Dynamic values in the prefix (the system prompt plus tool schemas) are something a cost profile flags. Please list them, and report how large the system prompt and the schemas are.

**Reference material.** The whole product manual is inlined into every request, whatever the customer asked. Record its size as a separate entry in the profile.

**Attachments.** Customer screenshots and PDFs enter the context at full size. Images, PDFs and large files handled this way should be listed next to the manual as input bulk.

**Output.** I can see where `max_tokens` is set, but nothing tells me how long visible replies run. The profile needs both the setting and the typical response length.

**Billing modifiers and refusals.** One path sets `speed`. Parameters such as `speed` and `inference_geo` can be billed above the standard rate, and our token dashboard would not reveal that, so confirm the rate on Anthropic's pricing page and note which requests use it. The dashboard also says nothing about responses that finish with `stop_reason: "refusal"`. Some of those are billed. Please count them, and if the share is meaningful, give them their own cost line.

None of these comments asks for a change of model or effort. On the Claude API those are tradeoffs against quality, and they come after the levers that lower spend without lowering output quality.